On a hardware test bench, a Rust program asks Claude to flash firmware onto boards, a step that takes minutes. Its author wants Claude to keep working in the meantime. She pastes one code block from the docs tutorial "Build an async tool loop" into her project and finds that it's only a fragment.

The tutorial's program for async tools on the Claude Messages API comes in five parts. All five go into one file, in the order given, and together they form the loop. With async tools, the application answers the flashing call at once with a `tool_result` block whose `status` is `"running"`, and sends a second `tool_result` block for the same call when the work ends. The program exists in eight languages: Python, TypeScript, C#, Go, Java, PHP, Ruby and Rust. She copies the five Rust parts in order and swaps in her flashing tool.